To read which tools a tool search returned in the Claude API beta Messages API, look for an array of `{"type": "tool_reference", "tool_name": ...}` entries. That array is named `tool_references`, and it lives inside a `tool_search_tool_search_result` object. An error object can occupy the same position instead, so check the inner `type` first. The enclosing response block, which also carries a `tool_use_id`, has the type `tool_search_tool_result`.